**Examples of unanticipated problems in the clinical-trial-protocol skill**

Anthropic's clinical-trial-protocol skill gives seven examples of unanticipated problems (events that are unexpected, at least possibly related to the research, and suggest greater risk than was known) for protocol Section 8.4:

- a cluster of similar adverse events suggesting increased risk
- a single occurrence of serious injury that was not anticipated
- a protocol deviation that increases risk to participants
- a breach of confidentiality
- loss of study drug or device
- a participant complaint about research conduct that raises safety concerns
- an error in the informed consent process affecting participant rights or welfare